**If I clear out a Claude Tag Bundle's write list, is Claude guaranteed to lose those repos?**

Not guaranteed. Removing a repository from one Bundle can leave access in place, such as access through another Bundle, so check for remaining access before you remove anything.

As for the removal itself, you take a repository out by sending its list without it, and you remove every entry by sending an empty list. With the Anthropic Python SDK and the Claude Tag API (beta, Claude Enterprise organizations only), clearing the write access list looks like this:

```python
client = anthropic.Anthropic()

result = client.beta.organization.claude_tag.bundles.repositories.update(
    "capp_011CZkZjLP1cWxj5EtMmdgbq",
    repositories=[],
)
```

The read-only list isn't in this request, so it keeps its entries.